A platform engineer at a video game studio is curious about what happens when the assistant runs code for a teammate. Where does it run? Can it reach the open internet? Can it see the logins for the tools it connects to?

Anthropic's October 2026 description of the unified Claude experience, where Claude chat and Claude Cowork are one product for Claude Enterprise, answers all three. Claude does agentic work in cloud sessions, and each session runs in its own isolated virtual machine. Network egress, meaning outbound network traffic from that machine, is off by default for Claude Enterprise. Credentials for connectors are kept outside the sandbox where the work executes. For the full architecture, Anthropic points to the security best practices guide on the Anthropic Trust Center.